**New here. After Sign in with Claude, how do I safely find out whether the person already has an account under their email?**

When the ID token's `sub` (the person's identifier for your app) is new to you, match the email in two stages. This needs the `email` scope, and Sign in with Claude is in beta.

1. Look up accounts by the ID token's `email` claim, ignoring case.
2. In your own code, compare each address that comes back with the claim.

The second stage matters because your database might match addresses that aren't the same, which could let your user into another person's account. When a returned address differs from the claim, that account doesn't have your user's address. Leave it unchanged.